**Q: How can I see how much of each team's shared budget is left in Claude Enterprise? And why do some groups just show a dash?**

Open Organization settings > Usage, select the "By group/tier" tab, and look at the Pooled budget column. A pooled group budget is the shared monthly amount that a group's members draw from, and it's in beta for Claude Enterprise plan organizations.

You can check the column at any time. It shows each group's pooled budget and how much of it has been used this month. The bar turns amber at 75% and red at 90%. A dash means that the group has no pooled budget.